**Logging GitHub MCP tool calls to the Claude Code debug log**

A hook message lands in Claude Code's debug log, without cluttering the stdout that JSON output uses, when the command redirects it to stderr with `>&2`. This command does so with the name of the tool Claude is about to use, read from the hook's stdin JSON:

```bash
echo "GitHub tool called: $(jq -r '.tool_name')" >&2
```

To limit it to the GitHub MCP server's tools, register it as a command hook on `PreToolUse` with `"matcher": "mcp__github__.*"`.